**One plugin archive needs a different auth header than the rest of my Claude Code marketplace**

My marketplace source already has `headers` with an `Authorization` value. A single plugin's archive needs another token. Do I have to split it into its own marketplace?

**Answer:** No. Give that plugin's entry in `marketplace.json` a `headers` object. It holds the HTTP headers that Claude Code sends when it downloads that entry's archive.

```json
"headers": { "Authorization": "Bearer <token>" }
```

A header set on the entry replaces a header of the same name from the marketplace source's `headers`, where the marketplace source is the object that says where Claude Code fetches the marketplace file. Your entry's `Authorization` therefore wins for that download. The field requires Claude Code v2.1.238 or later.